**Q: Why is Spotify investing in prototyping, and who is it for?**

It is aimed at both engineers and non-engineers, according to Niklas Gustavsson, Spotify's Chief Architect and VP of Engineering. Speaking with Boris Cherny in Spotify's Office Hours interview, he said prototyping in particular was something Spotify was "making a big investment in." His reason was a change in who can build software. Claude and similar tools, he said, allow anyone to take an idea, "whatever that idea is, express that in natural language and have Claude go implement that." Natural language here means ordinary written description, as opposed to program code. That is why the investment covers what he called "the non-engineering cohort" alongside engineers.